Ten models accept a system instruction added mid-conversation on Claude Platform on AWS, and none of them belongs to the Claude Mythos family. Three are Claude Fable versions (5.2, 5.1 and 5), four are Claude Opus versions (5.6, 5.5, 5 and 4.8), two are Claude Sonnet versions (5.6 and 5.5), and one is Claude Haiku 5.5. The feature is mid-conversation system messages, used through `role: "system"` messages in the Messages API or `system.message` events in Managed Agents.